**How to reset a password with the sample `AuthSystem`**

Anthropic's guide "Scaling agentic coding across your organization" shows a Python `AuthSystem` class as Claude Code's response in its test-driven development example. A password reset in that class takes two calls.

**1. Request the reset.** Call `request_password_reset` with the email address. For a known user it generates a reset token, passes it to `_send_reset_email` and returns "Reset instructions sent". The guide leaves `_send_reset_email` as a placeholder, with a comment that actual email sending should be implemented in production. For an address that is not registered, the method still returns `'success': True`, with the message "Reset instructions sent if email exists". The comment beside that line explains the choice: "Don't reveal if email exists or not".

**2. Submit the token and the new password.** Call `reset_password` with both values. It first hands the token, a JSON Web Token (JWT), to `_verify_reset_token`, which turns away any token whose `type` claim is not `reset` and reports "Invalid token type". A rejected token stops the process:

```python
token_data = self._verify_reset_token(reset_token)
if not token_data['valid']:
    raise AuthenticationError("Invalid or expired reset token")
```

When the token is accepted, the new password is validated, hashed with bcrypt and saved through `update_password`:

```python
password_hash = bcrypt.hashpw(new_password.encode('utf-8'), bcrypt.gensalt()).decode('utf-8')
self.db.update_password(token_data['user_id'], password_hash)
```

Registration uses the same `bcrypt.hashpw` and `bcrypt.gensalt()` pattern. At the next login the password is checked with `bcrypt.checkpw(password.encode('utf-8'), password_hash.encode('utf-8'))`.